A medical lab's results portal builds its Claude tool definitions from database rows, so that function arguments always come back in the expected form. A reviewer wants a checklist of the spots where the generator could leak patient details into a definition.

The portal uses strict tool use on Claude Platform, where `strict: true` makes Claude's tool inputs follow the tool's `input_schema`. Protected health information (PHI) must not be placed in any of these parts of that schema:

- Property names, such as a field named after a patient.
- `enum` values, such as a list of one patient's diagnoses.
- `const` values, such as a fixed patient record number.
- `pattern` regular expressions, such as one that spells out a patient identifier.

Compiled schemas are cached apart from message content and lack the same PHI protections. The reviewer checks all four spots and has the patient data moved into prompts.